**Whose cost and whose delay is the eval reporting?**

People run evals on Claude applications mostly to learn how much quality a given cost and latency will buy, and a pass rate by itself rarely tells them. Token, cost and latency figures have to fill the gap, and they can do so only when they describe the model being tested. A figure shaped by the surrounding harness answers a different question. Checking every performance metric for this kind of contamination is known as metrics hygiene.